**How to start using a Claude Fable model**

Claude Fable 5.2, Fable 5.1, and Fable 5 are reachable on paid Claude plans from eight places: Claude on the web, Claude Mobile, Claude Desktop, Claude Cowork, Claude Code, Claude Design, Claude for Microsoft 365, and Claude Tag.

1. **On the web, in Claude Desktop, or in Claude Mobile,** open the model picker and select "Fable 5.2," "Fable 5.1," or "Fable 5."
2. **For Claude Cowork,** update Claude Desktop first. Cowork needs the latest version of Claude Desktop to use Fable models.
3. **For Claude Code,** confirm that your version meets the minimum for the model you want. Fable 5 needs 2.1.170 or later, Fable 5.1 needs 2.1.255 or later, and Fable 5.2 needs 2.1.321 or later.
4. **Know how the usage will be paid for before you begin.** On Max, Ultra, premium Team seats, and premium seat-based Enterprise seats, Fable models can take up to 50% of your weekly usage limits at no extra cost. After that you either continue with usage credits or change to another Claude model. On Pro, standard Team seats, and standard seat-based Enterprise seats, Fable models run on usage credits from the start. Usage credits are pay-as-you-go payments for usage beyond what the plan includes.

The Fable limit and the usage credit rules in step 4 are the same across Claude on the web, Claude Mobile, Claude Desktop, Claude Cowork, and Claude Code. A Pro subscriber who selects Fable 5 on a phone is under the same credit rule as when using Fable 5 in Claude Code.